Whenever Sofia ships a fix to the support team's ticket plugin, she messages everyone to restart the app and asks IT whether the configuration needs changing. Her company uses Claude Desktop on 3P with per-plugin auto-install from a trusted origin: a `url` marketplace served from the origin of its inference gateway or bootstrap server, where `marketplace.json` marks individual plugins for installation. In that setup, Claude Desktop picks up a newly published version without a configuration change or an app relaunch, so her messages are unnecessary.

The mark that she chooses decides what users can do. A plugin marked `"auto_install"` that a user removes stays removed. Users can't remove or turn off a plugin marked `"required"`, and Claude Desktop installs it again for a user who removed it under an earlier version. Since every agent needs the ticket plugin, Sofia marks it `"required"`.